A university system runs one Claude Enterprise organization per campus, all linked under one parent organization. A developer is building a central activity viewer and wants events from every campus in one place. The fallback plan is a key per campus and a script that merges the results.

A single key can serve, depending on where it is made. On a new Enterprise Admin API key, Compliance API scopes reach all linked organizations only if the key is created at admin.claude.com. A new key created anywhere else doesn't get that reach.

For the viewer, the scope to select is `read:compliance_activities`, which reads the Activity Feed. The request goes to the primary owner, because an organization owner can select Compliance API scopes only on a key for their own organization. These scopes work only while the Compliance API is on.